**Q: Our MCP tunnel proxy logs `upstream connection failed`, and sometimes `DNS lookup failed`. Where do I start?**

For an MCP tunnel in Claude Enterprise, both messages get the same set of checks, and you run them from the proxy's own pod (on Helm) or container (on Docker Compose). Look at three things from there:

* The host and port in the route, which is the proxy entry that points to your MCP server's internal URL.
* DNS.
* Any firewall or network policy.

On a Helm install with the chart's egress policy turned on, there is one more item: the MCP server has to be listed in the top-level value `networkPolicy.egress.mcpServers`.